# How to Start Using the Invezgo Connector with Claude

The Invezgo plugin, listed in the Claude marketplace, brings Indonesia Stock Exchange data (IDX, also Bursa Efek Indonesia or BEI) into Claude, along with your Invezgo portfolio and watchlist. These steps cover what you need before a first question.

**1. Check your plan.** The connector requires an Invezgo account with an active plan at one of four levels: ADVANCE, PRIME, MAX or ELITE.

**2. Add the plugin and sign in.** The marketplace listing has an "Add to Claude" button. Sign-in to Invezgo uses OAuth.

**3. Choose a language.** Invezgo's listing says questions can be written in plain English or Bahasa Indonesia. It describes the answers as backed by real market data for each listed stock (*saham*) and index, IHSG/JCI and LQ45 included.

**4. Try a prompt.** The listing offers four examples, three of which name a stock by its code:

- "Who are the biggest shareholders of BBRI?"
- "Show foreign net buy for BBCA this week"
- "Which brokers accumulated TLKM over the last month?"
- "Summarize my portfolio performance"

The first three ask about the market. The fourth asks about your own holdings in Invezgo.

**5. Know the limit.** Every tool in the connector is read-only. The listing states that it never places orders, moves funds or changes your account, so it cannot act on a buying or selling decision that you reach from its answers.